A school office administrator has just installed the Claude desktop app and doesn't know where to begin with handing over real work. Austin Lau, growth marketing lead at Anthropic, laid out five steps for a first 10 minutes with Claude Cowork in a June 3, 2026 article. Claude Cowork is the workspace where a user describes an outcome and Claude produces finished work. Step one is to open the Claude desktop app and switch to the Claude Cowork tab. Step two is to give Claude something to work with, such as files, a folder or a connected app. Third, tell Claude the outcome you want. Fourth, start with a real task you know well. The fifth step is to make Claude ask you questions before it starts. For the administrator, that could mean the term's attendance spreadsheets and a request for one summary sheet.